On the first day of term, a university's platform team watches a flood of class bookings and meeting notifications hit its Zoom integration at once, and one malformed message keeps failing every time a worker picks it up.

Backpressure and queueing is the consideration that addresses this in the Zoom plugin's distributed meeting architecture (anthropics/knowledge-work-plugins). It says to queue all webhook events and all meeting commands, and to use a dead letter queue (DLQ) for poison messages, meaning messages like the malformed one that cannot be processed.

In the plugin's reference topology, webhook traffic passes through a queue (Kafka, SQS or Rabbit) before projection workers handle it, and a Dead Letter Reprocessor sits among the Recovery Services. The webhook example publishes each verified event to the `zoom.webhook.raw` topic before acknowledging it.